`IZoomVideoSDKLiveTranscriptionHelper` controls real-time speech-to-text in the Zoom Video SDK for Linux and comes from `getLiveTranscriptionHelper()` on the SDK object. The session host can start and stop live transcription, while participants receive the transcription messages through callbacks. Because starting requires host privilege, the Zoom plugin's video-sdk/linux skill (anthropics/knowledge-work-plugins) checks `canStartLiveTranscription()` before it calls `startLiveTranscription()`.

```cpp
IZoomVideoSDKLiveTranscriptionHelper* ltt = video_sdk_obj->getLiveTranscriptionHelper();

// Check if transcription can be started (host privilege required)
if (ltt->canStartLiveTranscription()) {
    ltt->startLiveTranscription();
}
```